A new hire on a payments team keeps explaining the company's internal interfaces to an AI model that has never seen them. He asks whether any large firm has tried to build that knowledge in ahead of time. Delivery Hero was attempting this. According to the Claude customer story, Rodrigue Schäfer, its Vice President of Platform, was building a dedicated team, beyond the work on Herogen, the company's autonomous software delivery agent. That team would provide a Claude-based tool stack tailored to Delivery Hero's internal infrastructure. The stack would come with built-in context for connecting to three things: the company's payment APIs, its order APIs, and its proprietary infrastructure definitions. The effort was still being set up, so the stack was described as something the team will provide.